**If I move to a Claude model that dropped fixed thinking budgets, do I lose reasoning between tool calls?**

You don't lose it. On models that don't support extended thinking, adaptive thinking interleaves, meaning it thinks between tool calls, with no beta at all. The `interleaved-thinking-2025-05-14` beta has no effect on those models. What you must change is the thinking type, because they answer `"enabled"` with a 400 error.

Extended thinking, the deprecated mode with a fixed `budget_tokens`, works the opposite way. On a model such as Claude Opus 4.5, Claude thinks between tool calls only when the request carries `interleaved-thinking-2025-05-14`.